**Q: I'm pretty new here and keep seeing "adaptive" and "extended" thinking. Which one should a fresh project on Claude Sonnet 4.6 be built around?**

Build around adaptive thinking. In this mode, Claude Sonnet 4.6 decides for itself how much to think, and you steer that decision with the effort parameter, which defaults to `high` for this model on the Claude API.

Extended thinking is the other mode, from earlier Claude models. It is manual: you set the thinking budget yourself through `budget_tokens`. On Claude Sonnet 4.6, extended thinking is deprecated, so it's the wrong base for new code. If you find a tutorial that sets `budget_tokens`, it is showing the extended thinking mode, not adaptive thinking.